The head of customer support at a travel company has a chart of Claude adoption on screen and needs to get it to a board member who can't open the analytics dashboard. Her usual workaround is to copy the figures into a spreadsheet and redraw the chart. Analytics chat, the Enterprise plan feature in which Claude answers usage questions with charts and summaries, has an export built in. When Claude returns a chart, she hovers over it and clicks to download it. The exported file can be shared with stakeholders who don't have access to the analytics dashboard. Using analytics chat herself still requires the same permissions as the rest of that dashboard.